To show how a slash command works, the chief_of_staff_agent example in Anthropic's claude-cookbooks GitHub repository includes a small custom command written as a Markdown file. Its full path in the repository is `claude_agent_sdk/chief_of_staff_agent/.claude/commands/slash-command-test.md`. Two fields make up the YAML frontmatter, the metadata header that opens the file. The `description` field holds the text "example of how a slash-command works", which states the purpose directly. The `name` field matches the file name without its `.md` extension and identifies the command as `slash-command-test`.

```yaml
name: slash-command-test
description: example of how a slash-command works
```